**Q: Our practice profile says "aggressive." I take it the ip-legal cease-desist skill will give the infringer only a week or two and spell out what we could sue for. Correct?**

Yes. Under an aggressive enforcement posture, the `/ip-legal:cease-desist` skill from Anthropic's claude-for-legal repository instructs Claude to draft a firm cease-and-desist letter with a short deadline, often 7–14 days. The consequence language is explicit and names litigation, statutory damages, fees and injunctive relief. There is no settlement softening. Note the word "often": the 7–14 day range is typical for this posture, not a fixed rule. A posture override in the active matter's `matter.md` would also replace the aggressive practice default for that matter.